**`ai-governance-legal` and `regulatory-legal`**

`ai-governance-legal` is the Claude for Legal plugin that triages AI use cases against the team's registry. It also adds impact assessments across the regimes in scope, vendor AI review and reg-to-policy gap analysis. `regulatory-legal` supplies four tools: a regulatory feed watcher, a policy diff, a gaps tracker and an NPRM (notice of proposed rulemaking) comment-period tracker. Both are listed among the repository's transactional and advisory plugins.